**What moves `updated_at` on a plugin, and what does not (Plugins API)**

The `updated_at` timestamp of a Claude Enterprise Plugins API plugin changes on three kinds of events: the served version (the one members receive) changes, the plugin becomes pinned, or, normally, a new version is stored. A waiting version is the exception to the third case. It changes `updated_at` upon becoming the served version, and not necessarily at the time it is stored. Installation settings, shares, and a change to `content_scan` alone all leave the timestamp untouched.